**Two skills, and the wrong one seems to win**

A toy company built two Cowork skills for drafting product descriptions and wants to keep the more popular one. Staff launch the first by typing its name after a slash. Claude picks up the second on its own. In the Claude Enterprise Analytics API, the second looks far busier.

Because the company uses customer-managed encryption keys (CMEK), the comparison is uneven. Under CMEK, counting depends on how a skill in Claude Code or Cowork started:

- A user typed a slash command such as `/skill-name`: not counted.
- Claude invoked the skill without a slash command: counted.

The gap appears in skill usage and in the Cowork skill counts within user activity. The first skill may be heavily used and still show little, so these numbers cannot pick the winner or gauge Claude Code or Cowork use.